**Key concepts of the plugin-structure skill**

The `plugin-structure` skill, part of Anthropic's plugin-dev plugin, states that Claude Code plugins follow a standardized directory structure with automatic component discovery. It names five key concepts. The first is a conventional directory layout that allows automatic discovery. The second is manifest-driven configuration in `.claude-plugin/plugin.json`. The third is component-based organization into commands, agents, skills and hooks. The fourth is portable path references written with `${CLAUDE_PLUGIN_ROOT}`. The fifth is the distinction between explicit and auto-discovered component loading.